**When `/plugin install --marketplace` asks for confirmation**

`/plugin install <plugin> --marketplace <source>` in a Claude Code session behaves differently depending on the version and the kind of source. On v2.1.339 or later, typing the command with a git address such as `owner/repo` installs the plugin at user scope (enabled for you in every project on the machine) with no confirmation step. On earlier versions, or when the source is a local path or a hosted `marketplace.json` URL, you confirm the marketplace if you haven't added it yet, then choose an install scope in the plugin's details.